**Q: I'm new to this, so apologies if it's obvious. When the Claude Cookbooks `model-check` command reviews a pull request, how does Claude know which models are allowed? What does it do first?**

It starts by fetching a documentation page. The `model-check` command in anthropics/claude-cookbooks, which validates Claude model usage in a pull request's changed files, tells Claude to get the current list of allowed models from this address before any checking:

https://platform.claude.com/docs/en/about-claude/models/overview.md

Only after that fetch does Claude go through the checks on model references, beginning with whether each one belongs to the current public models list. The command file also names current models itself, but the fetched overview page is the one Claude should trust if the two disagree.